A community theater volunteer printed a web address for the season schedule on two hundred programs. Now he has heard that the site where he built the page is shutting down, and he worries the address will go dead. The answer depends on how he shared the page from standalone Claude Design (claude.ai/design), which closes on December 14, 2026.

If he used "Publish as artifact," the page is already an artifact in Claude, so closing the standalone version doesn't affect its link and he has no reason to reprint the programs because of the close. A temporary public link is a different thing: it expires on its own in about an hour, regardless of the close. If that is the kind of link he printed, it stopped working long ago.